**Grants that spare the customer a later update**

To avoid an update when Anthropic later starts making certain calls, the Amazon S3 Terraform file for Enterprise Frontier Safeguards (EFS) grants some of them early and marks each with a comment:

```hcl
# When this file was written, Anthropic did not make this call. It is
# granted so that a later use needs no update.
{
  Sid      = "DescribeBucketKey"
  Effect   = "Allow"
  Action   = "kms:DescribeKey"
  Resource = aws_kms_key.retention.arn
},
```

The same policy carries four more: `s3:GetIntelligentTieringConfiguration`, `s3:GetBucketTagging`, listing `inventory/*` and `safeguards-data/inventory/*`, and reading the `manifest.json` and `manifest.checksum` files of inventory reports. All five belong to `anthropic-verify`, the policy of the role for "Test setup" and later checks. This Terraform is a review copy; the runnable file comes from the **Connect storage** dialog box.